Fewer tokens than pointing a general agent at raw replay: that is the efficiency claim made in the Claude marketplace listing for a set of session tools. The listing attributes the saving to tools purpose-built for moving through dense session data. An agent calls them directly to open a session, jump to a moment, and inspect and compare state. They belong to Subtext, the session replay product built for agents.